A mobile DJ's planning tool has Claude Sonnet 5.5 order a set list by tempo and key and return it as JSON. Hoping for better orderings, the developer added a sentence asking the model to reason first. Nothing changed. His requests carry no tools and send `thinking: {"type": "between_tools"}`, the setting that runs the model without up-front thinking.

In a request without tools, Claude Sonnet 5.5 under `between_tools` doesn't think before answering, and a think-first instruction has no effect there. The instruction belongs with adaptive thinking, under which the model can think before it replies. He should switch to adaptive thinking and place this line at the end of the system prompt:

```text
Think the problem through before you answer.
```

With the line in place, Claude Sonnet 5.5 thinks before answering more often, though it is not made to do so on every request.